Calling the prompt template on every turn works until something about it changes: an edited sentence, a new release, a restarted worker, a different client. On Claude API models with preserved thinking, such as Opus 5.5+ and Claude Fable 5.2, the altered `system` text no longer matches what earlier thinking blocks recorded, and that reasoning is dropped (`drop_block`) or the request fails (`error`). The template should run once per conversation, at its start, with the output stored and resent byte for byte. This practice is called freezing the rendered prompt.